A school lunch menu aggregator has a pre-launch checklist with the line "the agent cannot run scripts in pages." The developer ticked it because `javascript_exec` is turned off and the browser container has strict outbound rules.

The line isn't true yet. In the browser toolset of the Claude Python and TypeScript SDKs (beta), a `javascript:` URL sent to `navigate` runs script in the current page whether or not `javascript_exec` is off. Container egress rules don't stop it either.

The SDK never checks a URL's scheme, so the driver (the code you supply to operate the browser) must refuse `javascript:` itself. Allowing a short list of schemes is enough for most drivers, which need only `http` and `https`. Anthropic's example URL policy, which isn't production grade, allows just those two plus `about:blank`, so it rejects `javascript:` URLs before `navigate` runs.